**How to narrow the agent list returned by `anthropic_beta_bedrock_agents`**

`anthropic_beta_bedrock_agents` is a data source in the Anthropic Terraform provider, which is public beta software installed by `terraform init` from the address `anthropics/anthropic`. The data source places the agents that it finds in its read-only `items` list. These steps control which agents, and how many, end up there.

1. **Start from the defaults.** None of the arguments is required. You can set any of `created_at_gte`, `created_at_lte`, `include_archived`, `max_items` and `betas`, or leave them all out. The first four shape the results, and `betas` adds values to the `anthropic-beta` header.

2. **Decide on archived agents.** The Boolean `include_archived` defaults to false, which keeps archived agents out of the results. Set it to true to bring them in.

3. **Bound the creation time.** Give `created_at_gte` a time, as a string, to return agents created at or after that moment. Give `created_at_lte` a time to return agents created at or before it. Both limits are inclusive, so an agent created exactly at the stated time is returned.

4. **Cap the count.** The number in `max_items` is the most items that the data source will fetch. Omitting the argument fetches all items, and so does setting it to 0.

The following block applies steps 2 and 4. It asks for at most 25 agents and allows archived ones among them:

```hcl
data "anthropic_beta_bedrock_agents" "sample" {
  include_archived = true
  max_items        = 25
}
```

With `max_items = 0` in place of 25, the same block would fetch every agent, archived or not.